A freelance designer builds apps for several clients and belongs to more than one shared working area. Before touching anything, he wants to confirm who he is signed in as and see which of those areas exist, so that work lands in the right place.

The Lovable MCP Server, the Lovable connector in the Claude marketplace, has three tools for the account and for workspaces:

```
get_me
list_workspaces
get_workspace
```

The names map onto his questions. `get_me` is the account tool, `list_workspaces` is the one that lists workspaces, and `get_workspace` is its singular counterpart for one workspace. These three sit among the server's 24 tools, which together let users create, iterate on, inspect, and deploy Lovable projects. The designer gets them by choosing "Add to Claude" on the Lovable listing.